In a large monorepo, a payments developer keeps skills in `packages/billing/.claude/skills`. He starts Claude Code at the repository root with the Bash sandbox on, and the billing skills never load.

This follows from a change to nested skill loading in Claude Code 2.1.319 (November 6, 2026). With the Bash sandbox on, skills in `.claude/skills` folders below the starting folder load only if Claude Code is started there or the user goes there with `/cd`.

He has two ways to get the skills. One is to launch from the package:

```bash
cd packages/billing
claude
```

The other is to move there inside the running session:

```
/cd packages/billing
```

The change was stated for sessions with the Bash sandbox on.